At nine this morning, a news tagging service switched to a trimmed prompt on the Claude API. By afternoon its developer wants to know whether tokens and dollars went down, without waiting for tomorrow.

Tokens and dollars come from different places on the same day. For tokens, a Console organization can read `usage_report/messages` with hourly buckets, meaning usage grouped by hour. She uses it for both sides of the comparison, the hours before the switch and the hours after, with each range starting and ending on a bucket boundary.

For dollars, no legacy report has today's figures. Those come from `/analytics/cost`, and she waits until its `data_refreshed_at` value covers both the before period and the after period. Each comparison stays within one API, and it holds only where the service's traffic is attributable, which a shared API key can prevent.